Organizing a repository and creating a complete application are the two ends of the range of work that the Claude marketplace listing for Desktop Commander names. Both are meant to be requested in natural language. The listing attributes this range to the way the extension joins local filesystem access with full terminal control, so that Claude can touch files and run commands on the user's machine as one technical task requires.